"Looks like we have to drop it," wrote a developer on a crossword-clue generator sold to publishers. The team was preparing an AWS account so qualifying publishers' Claude requests wouldn't be retained, and a lookup on Amazon Bedrock couldn't find one of their models.

Dropping it would be premature. The lookup is the allowed-modes check used in zero data retention (ZDR) setup, listed in AWS's data retention guide as "Check a model's effective mode and allowed modes". Only `bedrock-mantle` has that request. Amazon Bedrock might offer the missing model solely on `bedrock-runtime`, where no such check exists, so a miss leaves the question open.

The answer comes after the account's retention mode is set to `none`. Send the model a test request. A reply means it works with ZDR. A `ValidationException` about the retention mode means restoring the earlier mode and contacting the Anthropic account team.